**I'm new to Managed Agents and just want a curl command that lists my sessions. What's the simplest one?**

This request calls List Sessions (`GET /v1/sessions`), part of the Managed Agents beta, directly on the Claude API at `api.anthropic.com`:

```bash
curl https://api.anthropic.com/v1/sessions \
    -H 'anthropic-version: 2026-10-21' \
    -H 'anthropic-beta: managed-agents-2026-04-01' \
    -H "Authorization: Bearer $ANTHROPIC_API_KEY"
```

Three headers go along with it: `anthropic-version` set to `2026-10-21`, `anthropic-beta` set to `managed-agents-2026-04-01`, and an `Authorization` header carrying your API key as a bearer token, read here from the `ANTHROPIC_API_KEY` environment variable. No query parameters are needed. A successful call returns status 200 with a JSON body holding `data`, `next_page` and `prev_page`.